**Removing a field before measuring a prompt**

A contract drafting assistant shows each user how large a prompt is before sending it. Its code copies the request, deletes the part that says who pays, and then asks the Claude API for the size. The developer assumed that the extra field would cause an error.

The deletion step can go. The field is `billing_policy`, which Linked billing (a beta feature of Claude Platform OAuth) uses to mark whether the app or a customer's linked Claude organization pays for a request. The token counting endpoint, `/v1/messages/count_tokens`, accepts `billing_policy` and ignores it.

There is one condition: the counting request must carry the beta header `user-profiles-billing-2026-10-01`. With that header in place, the assistant can leave `billing_policy` in the request when it counts tokens.